Tomás builds a small recipe app on weekends, and a friend told him that the Claude Console can be switched to a different color scheme. He has clicked around for several minutes without spotting the control, and he is now considering a browser extension that recolors web pages.

The setting he is hunting for is called Appearance, and it lives on the Claude Console's general settings page. The address is platform.claude.com/settings/general. Going straight to that URL saves him from searching through other pages, and it gives him the Console's own color mode control in place of an extension.

Tomás logs in to his Console account first, then enters platform.claude.com/settings/general in the address bar. Under Appearance on that page, he selects the color mode he prefers from System, Light, or Dark.